**Q: How widely has DoorDash deployed Claude, and does its CTO use it himself?**

DoorDash runs Claude Code across its entire company and gave every one of its 4,000 employees access to Cowork, according to the Office Hours with Boris Cherny episode featuring co-founder and CTO Andy Fang. He talked with Cherny, who created Claude Code at Anthropic, about delivering customer value faster by raising AI fluency across the company. Fang does use it personally: "It wasn't until I was using Claude Code that I was shipping production code again. I had a major comeback."